`ccr_agent_proxy_rule_updated` isn't limited to domain entries: the Activity Feed also records it when a Claude Tag Bundle credential's hosts or paths change. Likewise, `ccr_agent_proxy_rule_created` is recorded when a credential is added. A credential's rule events have the same fields as a domain entry's: `hosts`, `ports`, `methods`, `hosts_truncated`, `ports_truncated`, `path_pattern_count` and `action`. None of these events holds a secret or the text of a path. The Claude Tag API is in beta for Claude Enterprise organizations only.